**`CLAUDE_CODE_ENABLE_DEPRECATED_ADVISOR`**

`CLAUDE_CODE_ENABLE_DEPRECATED_ADVISOR` is an environment variable that keeps Claude Code's deprecated advisor tool usable after it turns off in January 2027. The advisor is a second, typically stronger model that Claude consults at key moments of a task. Set the variable to `1`, then restart Claude Code:

```
CLAUDE_CODE_ENABLE_DEPRECATED_ADVISOR=1
```

The variable requires Claude Code v2.1.353 or later.